**Glossary: chats and sessions in List User Activity**

These terms apply to chats in Chat and Cowork unified as the Claude Enterprise Analytics API reported them after its November 20, 2026 change.

**Cowork cloud session.** A sandbox where Claude runs code.

**Previous rule.** A chat became a session once it moved into a Cowork cloud session, and it still counted as one on later days. Uploading files of certain types could be enough to cause the move.

**New rule.** A session opened at the first moment in a UTC day when Claude succeeded at running a Bash command, creating a file, or editing a file in the chat. It closed when that UTC day ended.

**Rollout.** Chats switched rules gradually, and existing chats could switch later than new ones. A chat stayed on the previous rule until it switched, its earlier activity was not recounted, and the API did not indicate which rule applied to it.

**`chat` and `sessions`.** The two objects inside `chat_cowork_unified_metrics` in the List User Activity endpoint.

**`message_count`.** Messages before the session's start went to `chat`, and later ones went to `sessions`. The count could go up or down in either object.

**`action_count` and `file_edit_count`.** Tool actions and file edits were recorded in `sessions` during the session. Both counts could move in either direction.

**`sessions.distinct_session_count`.** This figure could be higher, or lower for some users.

**`chat.distinct_conversation_count`.** A chat was included for each day on which it got a message, even a message that counted in `sessions`, so this figure could be higher.

**Artifact counts.** These could shift between `chat` and `sessions`.